**Rollout done on both routes. How do I verify the plugin really arrived?**

Check each surface separately after rolling out your Team or Enterprise organization's plugin through claude.ai organization settings and Claude Code managed settings. For claude.ai, look as a member: open **Customize > Plugins** (https://claude.ai/customize/plugins) and confirm that the plugin appears. If the sidebar shows **Plugins** instead, open that. For the managed settings route, go to a developer's machine, start Claude Code and run:

```
/plugin
```

The `/plugin` command lists the marketplace and the plugin. The first check tells you the plugin reached members' accounts, and the second tells you Claude Code installed it on the machine.